Eleven Claude models reached through InvokeModel, outside AWS GovCloud, can have a long response paused and then finished with a token. Three are Fable models (Claude Fable 5.2, 5.1 and 5), two are Mythos models (Claude Mythos 5.2 and 5.1), three are Opus models (Claude Opus 5.5, 5 and 4.8), two are Sonnet models (Claude Sonnet 5.5 and 5), and the last is Claude Haiku 5.5. This is the coverage of Resumable Messages, a Messages API beta, on Amazon Bedrock (bedrock-runtime), where Converse requests are left out.